Token-efficient tool use was a beta feature that Anthropic announced on March 13, 2025 for Claude 3.7 Sonnet. It let the model call external tools and functions while spending fewer output tokens. Anthropic said the feature reduced output token consumption by up to 70%, and it reported that early users had seen a reduction of 14% on average.